**Design note: faster first output in a Claude chat application**

*Goal.* Shorten the time between a user's message and the first visible text, in a chat product built on the Claude API.

*Current design.* The product uses per-message effort, the form of the effort setting that changes how much the model works from one user turn to the next while keeping the cached prefix. Routine turns run lower and hard turns run higher.

*Proposal.* Turn off up-front thinking, meaning the reasoning the model does before it emits anything visible.

*Open questions, in order.*

1. **Does the model allow it?** Acceptance varies. Certain models take a setting that disables thinking, or just its up-front part, at particular effort levels, and others refuse the setting. The answer is needed for our model at each level we send.
2. **Does it work with what we already have?** Settings that disable thinking, fully or up front, may not combine with per-message effort. If they conflict for our model, we have to choose one of the two.
3. **Is there a long opening think to remove?** This lever acts on time to first visible output and pays off only where replies would start with extended thinking. Our logs should show how often that occurs.
4. **What does it cost in quality?** Answers can get worse, so the eval decides.

*Alternative set aside.* Disabling thinking entirely usually shortens the whole task, but it is the steepest capability trade among the latency levers and may give up a large share of quality. Our target is the first output, so the narrower setting is tested first.